The form of an upload target and the `requestState` value each have size limits in Claude connector uploads, which use the experimental `io.modelcontextprotocol/files` MCP extension. The form allows 32 fields, names of up to 128 bytes, values of up to 8,192 bytes, and 65,536 bytes altogether; beyond that, Claude refuses the upload request. `requestState`, the value that the MCP server returns in its upload request and receives again in the second call, should remain under 32,000 ASCII characters, or Claude can refuse the request.